**Removing an abandoned prototype for good**

Samir leads an engineering team that dropped a prototype site built in Claude Code. He wants it gone, and he wonders whether the earlier versions would linger or whether he could change his mind next week.

Delete Code Artifact, an endpoint of Anthropic's Compliance API, handles the removal. The site is an Artifact, the API's term for a page, site or document made with Claude, and the call is:

```
DELETE /v1/compliance/apps/code/artifacts/{artifact_id}
```

This permanently deletes the Code Artifact and all of its versions, so no earlier version stays behind. The operation is destructive and cannot be undone, which settles Samir's second question. If anything is worth keeping, he should download it first, for example with `GET /v1/compliance/apps/code/artifacts/{artifact_id}/content` for the current content, and confirm the `artifact_id` before sending the request.